**Cloning from a git host that needs a sign-in**

On a Claude Code self-hosted runner that doesn't use Anthropic-managed git, HTTPS clones travel through the self-hosted Agent Proxy (public beta), and the git sign-in stored on the machine isn't used. The exception is a repository prepared by a `checkout` hook, but a clone made by that hook goes around the proxy and is blocked by the runner egress rule. For a host that requires authentication, add a credential for it to a Claude Tag bundle that applies to the runner's sessions.